The after-season-cleanup skill finds Etsy listings that still have holiday tags after the holiday and swaps the tags back. It ships with Seasonal Planner for Etsy, a plugin listed in the Claude marketplace. The skill is meant for use when a holiday is over and a seller asks to remove Christmas, Valentine or other seasonal tags.